"The founder's playbook," Anthropic's May 14, 2026 guide to building an AI-native startup, explains three tasks that founders can carry out with AI. It shows how to validate a problem hypothesis, how to map a competitive landscape, and how to run customer discovery. These are among several topics the playbook covers across the startup lifecycle.